**I want separate counters for tool calls Claude makes itself and calls made by its scripts. Is there anything in the response to branch on?**

Yes: `caller`. Every `tool_use` block in a Claude API response carries this field, and it shows how the tool was called. A traditional direct call has `"caller": {"type": "direct"}`. A call made through programmatic tool calling, meaning Claude's code invoked your tool from a code execution container, names the code execution caller and adds a `tool_id`:

```json
{
  "type": "tool_use",
  "id": "toolu_xyz789",
  "name": "query_database",
  "input": { "sql": "<sql>" },
  "caller": {
    "type": "code_execution_20260120",
    "tool_id": "srvtoolu_abc123"
  }
}
```

Branch on `caller.type`. The programmatic value is always `code_execution_20260120`, even when the request declared `code_execution_20260521`. Programmatic calls need code execution version `code_execution_20260120` or later.